# How to tell whether to refresh a marketplace or update Claude Code

Two things on your machine can be out of date when a Claude Code plugin install fails: your local copy of the marketplace (the catalog of plugins) or Claude Code itself. Read the message, then follow the matching steps.

## `not found in marketplace` with a refresh hint

The hints `Your local copy may be out of date — try claude plugin marketplace update <marketplace>` and `The marketplace couldn't be refreshed (...)` mean the lookup ran without a refresh, as happens offline.

1. In a session, run `/plugin marketplace update <marketplace>`.
2. Install again.
3. If the message repeats, check the plugin name.

## `Plugin archive integrity check failed`

This one concerns plugins distributed as zip archives. The entry's `archive` source pins a `sha256` digest, and the download didn't match it, so Claude Code adds `The archive was not installed.` and leaves the plugin cache as it was. Either the file changed after pinning, the digest was entered wrongly, or the URL serves another file.

1. Run `/plugin marketplace update <name>` in a session, in case the entry was corrected.
2. Retry the install.
3. If the digests still disagree, ask the marketplace owner which file they pinned before you install.

## `This plugin uses a source type your Claude Code version does not support`

Here the outdated piece is Claude Code, which can't fetch the source type the marketplace entry uses. The message adds `Update Claude Code and try again.`

1. Update Claude Code.
2. Retry the install.